In the Ship Your First Managed Agent workshop from Anthropic's anthropics/cwc-workshops repository, Claude Code writes all of the code. The participant pastes one prompt per part and then talks to the agent just built, with nothing to type by hand. Part 1 is allotted 10 minutes, Part 2 gets 15 and Part 3 gets 12. Their prompts, in order, are:

```
get the agent online
```

```
give it a team of investigators
```

```
give it memory
```